During online choir rehearsals, the director Ingrid sometimes greets the whole group in text and sometimes wants to send one singer a quick note about their part. Her nephew is building the rehearsal app on the Zoom Video SDK for Web and needs both kinds of message, plus a dropdown of names.

The chat client, obtained with `client.getChatClient()`, has one method for each need. `sendToAll` reaches every participant, `send` delivers a private message to a single user ID, and `getReceivers` lists the users who can be messaged. The Zoom plugin for Claude shows them like this:

```javascript
await chatClient.sendToAll('Hello everyone!');

const userId = 12345;
await chatClient.send('Hello!', userId);

const receivers = chatClient.getReceivers();
receivers.forEach(user => {
  console.log(user.displayName, user.userId);
});
```

Each receiver has a `displayName` for the dropdown label and a `userId` to pass to `send`.